Three weeks before a Model Context Protocol (MCP) specification release, a security researcher named Leila finds a critical flaw in the frozen text. She wonders whether the fixed calendar blocks a fix and whether to describe the flaw publicly to get attention.

MCP SEP-3398 (Release Cycle Updates, accepted 2026-10-14) allows critical security corrections during freezes. Its emergency process requires a full Core Maintainer vote, review by affected implementation maintainers, and relevant validation before merging. The primary release manager coordinates the exception and opens the vote on the corrective pull request.

Leila should use MCP's existing security reporting and disclosure process, since the emergency process preserves coordinated disclosure. Public queue entries and release notes must not reveal embargoed vulnerability details prematurely. SEP-3398 itself adds no new protocol attack surface, authentication behavior or handling of user data.